# Walkthrough: A Run of the Iterative Collection Pattern

Some Claude Code slash commands need the same detail for several items. The command-development skill in the plugin-dev plugin (anthropics/claude-plugins-official) covers this case in its interactive-commands reference as "Iterative Collection", Pattern 4. The pattern relies on AskUserQuestion, the tool that shows a user a question with options. Its example gathers a role for each member of a project team, and a run proceeds in this order.

**Before any question.** The command's YAML frontmatter reads `allowed-tools: AskUserQuestion, Write`. The reference's example commands list the asking tool beside the tools that act on the answers, and this command ends by creating a file.

**First call: the count.** The command asks how many items there are:

```markdown
Question: "How many team members should we set up?"
Header: "Team size"
Options:
  - 2 people
  - 3 people
  - 4 people
  - 6 people
```

Four options is the upper end of the reference's recommended 2-4 per question, a range that comes with advice to group related options and to avoid overwhelming the user with choices. AskUserQuestion also adds "Other" automatically, which lets the user give custom input.

**Repeated calls: one per item.** The answer sets N. For each member from 1 to N, the command asks "What role for team member [number]?" under the header "Role" and stores the response. The example's roles are Frontend Developer, Backend Developer, DevOps Engineer, QA Engineer and Designer. A user who picked "3 people" would see the role question three times.

**After the loop.** When all N members have been collected, the command creates one team configuration file that holds every member and role.